**I thought "local sessions" in the Compliance API just meant Claude Code in a terminal. Do the Excel add-in or the Chrome extension count?**

Both count, because the category is wider than the terminal. Local sessions run on users' machines while the users are signed in with their Claude Enterprise account, in these products:

- Cowork in Claude Desktop
- Claude Code in the terminal, Claude Desktop, or an IDE extension
- The Claude Science desktop app
- Claude for Microsoft 365 (Excel, PowerPoint, Word, Outlook)
- The Claude add-ins for Google Docs, Google Sheets, and Google Slides
- Claude in Chrome's classic side panel and scheduled shortcuts

Coverage is stable for Cowork, Claude Code, and Claude for Microsoft 365, and in beta for the rest. Organizations with HIPAA readiness enabled get only Cowork and Claude Code local sessions.